**Q: We'd like a person to sign off on risky decisions our agent makes on Claude Managed Agents. What's a practical way to build that pause?**

Make the hand-off a custom tool. The MongoDB Atlas fraud-review agent in the Claude Cookbook has a tool named `escalate`. When the agent calls it, the session waits at `requires_action`, the pause that every custom-tool call produces. The Python event loop routes that call to a `resolver` function that gets the human's verdict instead of to a data handler:

```python
if call.name == "escalate":
    result = {"human_decision": resolver(call.input)}
```

Here `call` is the `agent.custom_tool_use` event. The loop posts `{"human_decision": ...}` back as the tool result in a `user.custom_tool_result` event, and the session resumes. The system prompt tells the agent to then record that decision with `record_decision`.